**I assumed every Claude SDK spells its methods identically, so I copied the Python call for listing Managed Agents session resources into PHP. Wrong?**

Wrong, because the spelling depends on the language. In PHP, the call is `$client->beta->sessions->resources->list()`. Across the SDKs, the method that lists a Claude Managed Agents session's resources takes four forms:

| SDK language | Method |
| --- | --- |
| PHP | `$client->beta->sessions->resources->list()` |
| Java, Rust | `client.beta().sessions().resources().list()` |
| C#, Go | `client.Beta.Sessions.Resources.List()` |
| Python, TypeScript, Ruby | `client.beta.sessions.resources.list()` |

All four correspond to `GET /v1/sessions/{session_id}/resources` in the beta Managed Agents API. Each listed resource, such as a mounted GitHub repository, has an `id` (`ID` in C# and Go) that you use when updating it.